Olu manages developer tooling for a small agency and shipped a custom `/standup` command to his colleagues' Claude Code. People keep messaging him to ask what it does and what to type after it, so he pinned a note in the team chat that nobody reads.

The mods API lets the command explain itself inside Claude Code. When a mod registers a command with `$.command.register` in its `session.start` hook, two fields reach the user. The `description` appears beside the command in the list shown when someone types `/`. The `argumentHint` shows in the prompt after the person types the command and a space.

```javascript
on('session.start', async ($, e, next) => {
  await $.command.register({ name: 'standup', description: 'Summarize what changed today', argumentHint: '[days]' })
  return next(e)
})
```

After the session starts, a colleague who types `/standup` and a space sees `/standup [days]` in the prompt.